**If someone isn't in any of my team groups, Claude apps gateway just denies them the team models, doesn't it?**

It does the opposite. A developer who matches no entry in `managed.policies` receives every model in the catalog, which lets them bill any team's Bedrock application inference profile. Close the gap with a catch-all as the last policy in `gateway.yaml`:

```yaml
managed:
  policies:
    - match: {groups: [team-platform]}
      cli: {availableModels: [platform-claude-opus-4-8], enforceAvailableModels: true}
    - match: {groups: [team-data]}
      cli: {availableModels: [data-claude-opus-4-8], enforceAvailableModels: true}
    - match: {}
      cli: {availableModels: [claude-opus-4-8, claude-sonnet-4-6], enforceAvailableModels: true}
```

Anyone outside `team-platform` and `team-data` is now limited to `claude-opus-4-8` and `claude-sonnet-4-6`. Order matters, because by default the gateway applies the first policy that matches.